**Q: A colleague told me skill-creator considers shouting ALWAYS and NEVER in a skill a warning sign. Is that true?**

Your colleague is right. Anthropic's skill-creator skill, in the claude-plugins-official repository, says that writing ALWAYS or NEVER in all caps, or using very rigid structures, is a "yellow flag" when authoring a skill.

Its advice is to reframe the instruction if possible and explain the reasoning, so the model understands why the thing being asked for is important. The skill describes this as "a more humane, powerful, and effective approach." The guidance belongs to its "explain the why" principle for revising skills, and it is conditional: the reframing is recommended where possible.